For a weekend hackathon, a student is prototyping a personal planner and wants Claude to have every action that a hosted calendar service offers. He has begun typing out each action's name by hand.

That list is unnecessary with the MCP connector, a beta feature that lets the Messages API call remote Model Context Protocol (MCP) servers directly. A toolset, the entry in the `tools` array that configures a server's tools, enables all of them when it contains only its two required fields:

```json
{
  "type": "mcp_toolset",
  "mcp_server_name": "google-calendar-mcp"
}
```

With no `default_config` and no `configs`, the system defaults apply. Each tool has `enabled: true`, and each has `defer_loading: false`, so loading of its description is not deferred. The same request must define a server named `google-calendar-mcp` in `mcp_servers` and send an MCP beta header such as `mcp-client-2026-11-21`.